**`client.beta().vaults().archive` in the Anthropic Java SDK**

`client.beta().vaults().archive(...)` archives a Claude Managed Agents vault. A vault is the object that holds credentials for the MCP servers an agent declares. The method sits in the SDK's beta namespace, on the same `vaults()` service as `create`, and is called with the vault's ID, the `vlt_` value returned by `vault.id()`.

```java
client.beta().vaults().archive(vault.id());
```